**Our clinic wants Claude in Slack. Can we hook it up to the EHR and our mailboxes so it can help with more?**

Leave those disconnected. Claude Tag, the Claude app for Slack channels, falls outside Anthropic's Business Associate Agreement (BAA), so a healthcare organization should give it only tools that never contain protected health information (PHI). Your code host, issue tracker, and internal documentation are typical examples. Electronic health record systems stay unconnected, and so do clinical systems and anything you use to communicate with patients. Email and calendar deserve the same caution: assume they carry PHI, and don't connect them unless your compliance team has confirmed that they don't. This isn't legal advice, so go over the setup with your legal and compliance teams before turning Claude on.